`as const` on a schema passed to `jsonSchemaOutputFormat()` lets TypeScript work out the type of `response.parsed_output` automatically from that schema. The helper belongs to the Claude TypeScript SDK and supplies a plain JSON schema to `client.messages.parse()` for structured outputs, which make Claude's response follow the schema. When the schema is imported or generated instead, `parsed_output` has the type `unknown`.

```typescript
import { jsonSchemaOutputFormat } from "@anthropic-ai/sdk/helpers/json-schema";

const format = jsonSchemaOutputFormat({
  type: "object",
  properties: { name: { type: "string" }, demo_requested: { type: "boolean" } },
  required: ["name", "demo_requested"],
  additionalProperties: false
} as const);
// With output_config: { format }, response.parsed_output is typed as
// { name: string; demo_requested: boolean } | null
```